**Prompt caching and data retention**

Prompt caching in the Claude Messages API (`/v1/messages`) does not store prompts or Claude's outputs. It holds KV cache representations and cryptographic hashes in memory for the cache's time to live (TTL), then promptly deletes them after expiry. The feature is fully eligible for zero data retention (Legacy ZDR and the beta Enterprise Frontier Safeguards ZDR) and for HIPAA readiness.